**The server factory in MCP TypeScript SDK v2 must return a new `McpServer`**

A server factory in v2 of the MCP TypeScript SDK, the `createServer()` function handed to a transport, has to return a new `McpServer` from every call. Returning one shared instance is a bug that is easy to miss: manual tests and the self-check script pass, because they send one request at a time. When a request arrives while another is being served, it fails with `-32603` "Internal server error". The cause is reported only to the handler's `onerror` option.

```typescript
function createServer(): McpServer {
  const server = new McpServer({ name: "example-mcp-server", version: "1.0.0" });
  return server; // new on every call
}
```